**Seeing markup where a design was expected**

A florist asked Claude in Cowork to draft a one-page price list for her shop's website and a simple logo. When she opened the results, she saw lines of angle brackets where she expected flowers and prices, and she assumed the work had failed.

The files were being displayed as code on purpose. Claude Desktop v18.19841.1 (2026-12-01) changed some HTML, SVG and React files in Cowork tasks on the user's computer to show as code until the user chooses Show preview. Her price list was an HTML file and her logo was an SVG file, and the task was on her own computer.

She chooses Show preview to see the rendered page and logo. The change covered some files of these types, so not every HTML, SVG or React file opens as code first.